Running an agent in an Anthropic-hosted Linux container with pre-installed tools is a beta capability on every platform that supports it. Beta is the status on Claude Models on Google Cloud (Anthropic managed), on Claude Platform on AWS, and on the Claude API alike. These containers are the cloud sandboxes of Claude Managed Agents, and the beta header that identifies the feature is `managed-agents-2026-04-01`.